The progress spinner in a recipe-costing app never stops. Its agent asked the app's own code for supplier prices ten minutes ago, yet the price function was never invoked. The client was written to act only once the session pauses.

This session runs on Claude Managed Agents and was created with `async_tools={"type": "enabled"}`. Async tools let the agent carry on while calls are open, so the session stays `running` as long as anything else can continue. For a call that waits on the client, a `session.status_idle` event might never come, and the same is true of the `session.status_idled` webhook.

The trigger has to move from the idle to the call itself. The client answers each call when its tool-use event arrives: for the price lookup, that means starting the function on an `agent.custom_tool_use` event whose `evaluated_permission` is `allow`.